**Preparing Docker on Linux to run Nextflow pipelines**

Using Docker with Nextflow on Linux takes a package install, a running service and group membership. The package comes from `sudo apt-get update && sudo apt-get install docker.io`. The service is enabled and started with `sudo systemctl enable --now docker`. Group membership follows from `sudo usermod -aG docker $USER`, and after that command logging out and back in is required. These steps are the Linux Docker setup in the installation guide of the nextflow-development skill, from Anthropic's bio-research plugin.